A transcript of an agent's run in Claude Managed Agents stays stored until the developer deletes it, so removing it is a step the developer takes. The resource that the transcript belongs to is the session, served under `/v1/sessions`. Sessions are stateful, and each one runs an agent in a sandbox of its own. Managed Agents is in beta and requires the header `managed-agents-2026-04-01`.